**npm dependencies for a manually set up MCP App**

The dependency installation step of MCP App manual setup uses two `npm install` commands. The first adds four Model Context Protocol packages (`ext-apps`, `server`, `node` and `express`, all under the `@modelcontextprotocol` scope) plus `express` and `cors`. The second, with `-D`, adds the development tooling: TypeScript, Vite, the single-file plugin, type definitions and `tsx`. MCP Apps development needs Node.js 20 or higher.

```bash
npm install @modelcontextprotocol/ext-apps @modelcontextprotocol/server @modelcontextprotocol/node @modelcontextprotocol/express express cors
npm install -D typescript vite vite-plugin-singlefile @types/express @types/cors tsx
```